**Which MCP tunnel service runs `init`**

In a Claude Enterprise MCP tunnel deployed with Docker Compose, one service runs this command:

```
init --api-url=https://api.anthropic.com --output=dir:/data --transport=relay --tunnel-id=${TUNNEL_ID:?} --tunnel-domain=${TUNNEL_DOMAIN:?} --skip-token --register-ca
```

It has no separate image: `${PROXY_IMAGE:?}`, the `tunnel-gateway` image, is started at the entrypoint `/setup`. Its output location, `/data`, is the host's `./data` directory through the volume `./data:/data`, and `profiles: ["setup"]` assigns its profile. The service is called `setup`.